**Keeping two Compliance API credentials in one shell without clobbering either**

*I exported my Console admin key as `ANTHROPIC_COMPLIANCE_ACCESS_KEY` so the cURL examples would run, and it replaced my Compliance Access Key in that session. Is there a cleaner way?*

Give each key type its own variable:

```bash
export ANTHROPIC_COMPLIANCE_ACCESS_KEY=sk-ant-api01-...
export ANTHROPIC_ADMIN_KEY=sk-ant-admin01-...
```

The separate `ANTHROPIC_ADMIN_KEY` name stops the Console Admin API key from overwriting the Compliance Access Key when you have provisioned both. The Compliance API cURL examples read `$ANTHROPIC_COMPLIANCE_ACCESS_KEY`, so change the command rather than the variable: substitute `$ANTHROPIC_ADMIN_KEY` when you call the Activity Feed with the Admin API key. That call works only if the admin key was created while the Compliance API was on for the organization.